# Troubleshooting: missing controls in the Claude Desktop Code tab

Several parts of the **Code** tab, where Claude Code runs in Claude Desktop, appear only under certain conditions.

**No cards beside the chat.** Those cards are the session details panel, which shows where the session runs, what it changed, and what it's running. It needs a started session and a chat wide enough to hold it. Start the session, or give the chat more width.

**A pane has no Minimize button.** **Minimize** keeps the Terminal, Browser, iOS Simulator, or a side chat visible at a small size. It takes Claude Desktop v4.0.0 or later, and with a third-party provider the minimum is v5.11492.0. The Browser pane doesn't have the button in a cloud session. Once a pane is minimized, its header has **Expand** to restore it and a close button beside that.

**The ⋯ menu has no Transcript view entry.** View modes govern how detailed the chat transcript is. If the menu after the session title shows **View options** instead, select it and choose a mode under **Transcript view**. Pressing Ctrl+O on macOS or Windows cycles through the modes.

**Thinking isn't among the modes.** It is listed only after Claude has produced thinking in the session you're viewing. The three modes are **Normal** (summarized tool calls, full text responses), **Thinking** (summarized tool calls plus Claude's thinking), and **Verbose** (every tool call, file read, and intermediate step, plus thinking).

**Summary mode is gone after an update.** Versions before 1.46388.1 list a Summary mode as well. After you update, a session that was still set to Summary opens in Normal.